**Search results look thin since I set an allowlist on my Managed Agents environment. Is something being filtered?**

Yes. Under `limited` networking in a Claude Managed Agents (beta) cloud environment, `allowed_hosts` applies to `web_search` and `web_fetch` even though both tools run on Anthropic's servers. They handle an unmatched host in different ways.

`web_search` omits results from hosts that `allowed_hosts` does not match, which is why you see fewer hits. `web_fetch` behaves differently: a call for a URL on an unmatched host returns an error result to the agent.

As an example, with only `api.example.com` allowed, search results from every other host are dropped, and fetching a page from any other host yields the error result.